An internal tool that sits idle over lunch and then answers its next request slowly shows a pattern with its own remedy on the Claude API. The delay falls on the first call after the lull, and prompt caching offers three levers for it: pre-warming, a longer cache duration and keep-alives. Every one of them is charged for. An application with steady traffic gains nothing from paying for them, and neither does one whose prefix is short.